**Interview question: who executes a custom tool in Claude Managed Agents?**

*Prompt for the candidate.* An agent in Claude Managed Agents (beta, `managed-agents-2026-04-01`) has a custom tool named `run_linter`. Your raw HTTP client sees an `agent.custom_tool_use` event with `id` `sevt_abc123` and `"evaluated_permission": "ask"`, meaning the call awaits approval. A person approves it. List everything the client must do.

*Weak answer.* "Send `allow`, then wait for the agent to continue." This misses that a custom tool runs on the client's side.

*Strong answer.* First, confirm the call by posting this event, using the paused event's `id`:

```json
{"type": "user.tool_confirmation", "tool_use_id": "sevt_abc123", "result": "allow"}
```

Second, run the linter, because approval leaves execution to the client. Third, return the output:

```bash
curl -X POST https://api.anthropic.com/v1/sessions/$SESSION_ID/events "${HEADERS[@]}" \
  -d '{"events": [{"type": "user.custom_tool_result", "custom_tool_use_id": "sevt_abc123", "content": [{"type": "text", "text": "No linting errors found."}]}]}'
```

`HEADERS` is a bash array with the content type, `x-api-key`, `anthropic-version: 2026-10-21` and `anthropic-beta: managed-agents-2026-04-01`.

*Follow-up 1: why two ID field names?* The confirmation event uses `tool_use_id` whichever tool-use event is paused, even a custom one. `custom_tool_use_id` appears in `user.custom_tool_result`.

*Follow-up 2: the session reports `requires_action`. Has the agent finished?* It has not. The session is waiting on the client, which replies with `user.tool_confirmation` when a call is paused or `user.custom_tool_result` when a custom tool's output is owed.

*Follow-up 3: can the result be sent first?* The result is sent once the call is allowed and the client has run the tool.